**`aws eks describe-cluster` prints the federation issuer**

`aws eks describe-cluster`, narrowed with a query, outputs the OIDC issuer URL of one EKS cluster:

```bash
aws eks describe-cluster \
  --name <cluster-name> \
  --query "cluster.identity.oidc.issuer" \
  --output text
```

The result resembles `https://oidc.eks.us-west-2.amazonaws.com/id/6FA42E7BFDE8549CB...`. It is registered as the federation issuer URL for Claude API Workload Identity Federation with projected tokens, and it equals the `iss` claim of tokens projected in that cluster. No two clusters share the value.